A consultant auditing a client's billing software has a stack of written bug descriptions from an AI agent, none with a script that demonstrates the attack. He needs to word the instructions for the agent that will check them.

Anthropic's guide "Using LLMs to secure source code" advises prompting this verification agent to disprove the findings. The prompt should have it assume that each finding is a false positive and search for reasons the finding is wrong. It should also include clear criteria the agent can use to determine whether a finding is a true positive.

According to the guide, this matters most in the consultant's situation, when the discovery agent's output includes no proof of concept (PoC). The aim is to exclude as many non-exploitable findings as possible, which reduces the effort spent on manual reviews.